**Q: I've been treating `requests` in the Claude Enterprise usage report as a plain HTTP call count. Is that safe for every row?**

Not for every row. In `GET /v1/organizations/analytics/usage_report`, the `requests` field normally counts the API requests within the row's scope. Sandbox / code-execution events are the exception: for those, `requests` counts execution spans, not HTTP requests, and the rows surface with `product: null`. A null `product` alone doesn't identify them, because `product` is also null whenever it isn't listed in `group_by[]`, and on grouped rows whose usage can't be attributed to a known surface. The field's type is number or null, so your parser should accept a null value too. This legacy endpoint requires a Claude Enterprise plan and an API key with the `read:analytics` scope.